Memory stores are the persistent memory feature of Claude Managed Agents, which is in beta. A store belongs to a workspace, and what it holds survives across sessions, so information saved during one session is still there for a later session that has the same store attached. The contents are individual text documents called memories. Stores are managed under `/v1/memory_stores`, or through `client.beta.memory_stores.*` in the Python SDK, and these endpoints use the beta header `agent-memory-2026-07-22`.